A founder of a small logistics software company has a clear picture of who buys her product but no list of real people to contact. She would like to type a sentence about her ideal buyer and get back names, emails and phone numbers.

The prospect skill in the partner-built Apollo plugin for Claude Code and Cowork is built for this. The plugin is kept in the GitHub repository anthropics/knowledge-work-plugins, and the skill is invoked as `/apollo:prospect`. It is a full pipeline from an ideal customer profile (ICP) to leads: she describes the customer in plain English, and the result is a ranked table of enriched decision-maker leads with emails and phone numbers. She could type:

```
/apollo:prospect procurement managers at manufacturing companies with 1000+ employees
```

That one description starts the whole run, from company search to the ranked list.